Siddharth Forde approves many actions in Claude Code and likes the option to stop being asked. He worries about agreeing permanently to something broader than the dialog showed him, especially when a long command gets cut off on screen.

Claude Code 2.1.235 improved permission dialogs on exactly this point. The display text and the "don't ask again" options now always match what a grant would cover, so what Siddharth reads describes what he is allowing.

There is a further safeguard for content that does not fit. When the contents cannot be fully displayed, the "don't ask again" option is withheld. On 2.1.235, if Siddharth finds that choice missing from a dialog, one reason is that Claude Code could not show him everything the grant would include.